**Q: I've generated a CA for our Claude Enterprise MCP tunnel, but I'm a regular developer on the team. Who uploads it, where, and do they need the private key too?**

An Owner or Primary Owner does the upload. That person goes to **Organization settings > Tunnels** in claude.ai (https://claude.ai/admin-settings/tunnels), opens the page for your MCP tunnel, and adds the file with **Add certificate**.

The file to send them is `ca.crt`, the certificate of your certificate authority (CA). Keep the CA key secret, since the upload step uses `ca.crt` and doesn't call for the key. Print the SHA-256 fingerprint of `ca.crt` before you send it, so that you can compare it with the row that appears after the Owner adds the file.